`elevenlabs_client.models.list()` returns the available ElevenLabs models in the Claude Cookbook notebook "Low latency voice assistant with ElevenLabs", where `elevenlabs_client` is an `elevenlabs.ElevenLabs` Python client. Each model has a `name` and a `model_id`. Its counterpart, `elevenlabs_client.voices.search().voices`, yields the voices, each carrying a `name` and a `voice_id`. The notebook prints both lists and keeps the first voice's ID for speaking the assistant's responses.

```python
for model in elevenlabs_client.models.list():
    print(f"{model.name}: {model.model_id}")

voices = elevenlabs_client.voices.search().voices
for voice in voices:
    print(f"{voice.name}: {voice.voice_id}")

selected_voice = voices[0]
VOICE_ID = selected_voice.voice_id
```